A document designer is building a Word layout for a research team and needs to know how many fields to leave room for in the small panel of headline figures on the front page. The team works from the initiating-coverage skill in the equity-research plugin of Anthropic's anthropics/financial-services repository. Task 5 of the skill calls this panel the rating box and requires it on page 1, the Investment Summary, which it treats as the most important page. The box shows six items: the rating, current price, target price, 52-week range, market cap and enterprise value. The rating takes one of five values: BUY, OUTPERFORM, HOLD, UNDERPERFORM or SELL. The designer sets up six rows and makes the rating field wide enough for UNDERPERFORM, the longest of the five labels.